**Q: I've built retrieval layers before, so I was about to write custom `save_memory` and `load_memory` tools for my Managed Agents setup. Is that needed if I use a memory store?**

You can skip those tools. In Claude Managed Agents, a memory store (public beta, header `agent-memory-2026-07-22`) is a workspace-scoped collection of small text documents that persists across sessions. You attach it by listing it in the session's `resources[]`, and it is then mounted into the container as a filesystem directory.

From there the agent reads and writes memories with the ordinary file tools. You also don't have to announce the directory yourself, because a system-prompt note tells the agent that the mount is there.